**`X-Api-Key`: what to update when migrating to Claude API version `2026-10-21`**

`X-Api-Key` stops being the header in which the Anthropic SDKs and the `ant` CLI send your API key once you move to the releases for API version `2026-10-21`. Any proxy or gateway that reads or sets `X-Api-Key` needs to use `Authorization` instead, or you can send the key in `X-Api-Key` yourself. Code inside your own program that reads `X-Api-Key` also has to change. Middleware, log filters and test stubs are examples of such code.